`Schema is too complex for compilation.` is a message that a structured outputs request can return on Claude 5.5 and earlier models, including Claude Mythos Preview. When it appears, or when a request reaches the limit of 24 optional parameters, make parameters `required` where possible. Each optional parameter roughly doubles a portion of the state space of the grammar, the compiled form of the schema. If a parameter always has a reasonable default, consider requiring it and having Claude provide that default explicitly.